**Creating a Zoom role and listing the existing ones**

Adding a new role through the Zoom Accounts API takes a `POST`, and seeing which roles exist takes a `GET`, with one path serving both purposes.

```http
POST https://api.zoom.us/v2/roles
GET https://api.zoom.us/v2/roles
```

The endpoint inventory in the rest-api skill of the partner-built Zoom plugin, found in the knowledge-work-plugins repository, names the creation operation `createRole`. The listing operation has an ID that matches its path segment, `roles`.